**Q: In the Python Claude Agent SDK, can my code react when a subagent starts up, or when a permission request or notification comes through?**

All three cases have a hook event, which is a point where the SDK calls your hook callback. Version 0.1.29 of the Python Claude Agent SDK added them together, each with its own input and output type:

- `SubagentStart` handles subagent startup, using `SubagentStartHookInput` and `SubagentStartHookSpecificOutput`.
- `PermissionRequest` handles permission requests, using `PermissionRequestHookInput` and `PermissionRequestHookSpecificOutput`.
- `Notification` handles notification events, using `NotificationHookInput` and `NotificationHookSpecificOutput`.

Check that your installed SDK is at 0.1.29 or later before you write hooks for these events.